Hand-written code that converts an MCP server's tool schemas and results into Claude API shapes is unnecessary in Go. Anthropic's Go SDK already produces tools that its beta tool runner, the automatic tool use loop, can take directly. The helper that does this work lives in its own package, and the first step is to install it with `go get github.com/anthropics/anthropic-sdk-go/v2/mcp`.